**From personal tool to shared infrastructure: the Airtree case**

Claude Cowork gives Claude access to a user's local files and lets it complete tasks autonomously. It brings agentic capabilities to non-technical knowledge work. One customer, the venture capital firm Airtree, came to treat it as something the whole firm shares.

Airtree backs founders in Australia and New Zealand. It has $2 billion in funds under management, and its portfolio of 130+ companies includes Canva, Airwallex and Linktree. In a customer Q&A with Anthropic, Partner Jackie Vullinghs explained how the fund rolled Cowork out across its teams and built it into shared firm infrastructure.

The mechanism Vullinghs described is reuse. Airtree staff create Skills to automate routine tasks, and a Skill built by one person could be used by everyone. For that reason, the firm saw that using Cowork across teams multiplied its value. In Vullinghs's words, "Cowork became shared firm infrastructure rather than just an individual productivity tool."

The supply of Skills also came from the staff themselves. When Anthropic asked what had been surprising about the way people across the firm picked up Cowork, Vullinghs pointed to self-organization: the team organized itself around building new Skills and workflows and did not wait to be shown what was possible.